**Cloud metadata server and Claude Code sessions**

The cloud metadata server should be blocked for the sessions' account or pod, not for the whole machine, on self-hosted Claude Code runners behind the Agent Proxy (public beta). Once it is blocked, credentials served from the metadata server stop reaching sessions. On a VM, the runner egress rule, the outbound network rule applied to runners, already refuses metadata addresses for the runner's user over IPv4 and IPv6, and other accounts keep their access. In Kubernetes, use your cloud's control.